A member may have connected a tool on their personal claude.ai account and still not see that connection when an admin adds access for Claude Tag in Slack. This is expected. Personal connectors sign in as a person and go on working in DMs, while a Claude Tag connector identifies the agent itself with a credential that belongs to Claude. Connectors that the organization set up on claude.ai are left out as well. What the admin sees in the **Add a connector** dialog is only the set of services where Claude can have its own credential.